**Writing your own assistant turns in a Messages API request**

*Do the `assistant` entries in my history have to be things Claude really said, or can I make them up?*

You can write them yourself. Earlier `assistant` messages in a Claude Messages API request don't have to come from Claude. In this Python request, the developer supplies the "Hello!" turn:

```python
message = anthropic.Anthropic().messages.create(
    model="claude-opus-5-6",
    max_tokens=1024,
    messages=[
        {"role": "user", "content": "Hello, Claude"},
        {"role": "assistant", "content": "Hello!"},
        {"role": "user", "content": "Can you describe LLMs to me?"},
    ],
)
```

The last position in `messages` is a special case. An `assistant` message placed last is a prefill, text for Claude to continue. Only Claude 4.5 and earlier models that aren't retired on your platform accept one; all other models return a 400 error.